`api_key_ids[]` limits `/v1/organizations/usage_report/messages` to the API keys whose IDs it receives. Each ID gets its own copy of the parameter:

```text
api_key_ids[]=apikey_01Rj2N8SVvo6BePZj99NhmiT&api_key_ids[]=apikey_01ABC123DEF456GHI789JKL
```

The List API Keys endpoint returns the organization's key IDs. This filter is part of the usage endpoint in Claude Platform's legacy Usage and Cost API, which is supported for Claude Console organizations and called with Admin API credentials.